A loan operations supervisor tried an AI tool that answers her questions well, yet her staff still have to open each system and carry out every step before a transaction is finished. She asks why good answers haven't shortened the queue.

Anthropic's article "Building AI agents for financial services" calls this the "process completion problem". Financial workflows need more than information: they need actions taken across multiple systems to actually complete transactions and maintain compliance. The article says the shift from traditional AI to AI agents, autonomous systems that can take meaningful actions within existing workflows, is particularly significant for financial services because it tackles this problem. Agents can bridge the gaps between systems, which is the work her staff are still doing by hand.